**Q: Steps to import my claude.ai history into Claude Desktop on 3P?**

Claude Desktop on 3P is the desktop app running on a third-party provider. Once your admins have turned import on:

1. Go to Settings > Import & export and click "Import…".
2. Click "Sign in to claude.ai…". In the browser, choose your work organization and click "Authorize."
3. Return to the app and click "Fetch export," then "Continue."
4. In the Cowork & Code step, choose how far back to include local sessions, or skip it. This step isn't available if import is limited to specific organizations.
5. Click "Import" in the Review step.
6. If a Duplicates step appears, pick "Merge into existing" or "Keep separate" for each project.